A general counsel at a hospitality group has ten minutes to learn how far the company's written policies fall short of a changed rule. He needs a quick sense of which shortfalls are small and which are total.

The `policy-diff` skill in the regulatory-legal plugin (Anthropic's claude-for-legal repository) gives each gap between a regulatory requirement and a company policy one of three labels. None means the policy already covers the requirement. Partial means the policy addresses one part of it but not another. Full means the policy either contradicts the requirement or doesn't address it.

These labels appear in each requirement's detailed comparison and again in the Gap column of the summary table, next to the requirement, the affected policy and the owner. The general counsel can scan that column first, then read the detailed blocks for the Partial and Full rows.